The audit phase of the `eval-audit-and-sweep` skill, from Anthropic's "Picking the Right Model" workshop, is run by opening Claude Code in an eval repo where the skill is installed and pasting the prompt from the workshop README:

> Use the eval-audit-and-sweep skill to audit this eval suite. Walk through task design, harness design, metrics hygiene, and grader design, cite specific files and task IDs, and offer to fix anything small you find.